An analytics page for a document Q&A product counts tokens from each response's top-level totals. The developer wants to see the declined first try as well when a second model ended up answering.

With server-side fallback (beta `server-side-fallback-2026-07-01`, Messages API), `usage.iterations` lists each attempt. The `type` is `message` for the requested model and `fallback_message` for a fallback model. In this response, `FALLBACK_MODEL_ID` stands for the fallback model's ID:

```json
"usage": {
  "input_tokens": 412,
  "output_tokens": 264,
  "iterations": [
    {
      "type": "message",
      "model": "claude-opus-5-5",
      "input_tokens": 535,
      "output_tokens": 0,
      "cache_read_input_tokens": 0,
      "cache_creation_input_tokens": 0
    },
    {
      "type": "fallback_message",
      "model": "FALLBACK_MODEL_ID",
      "input_tokens": 412,
      "output_tokens": 264,
      "cache_read_input_tokens": 0,
      "cache_creation_input_tokens": 0
    }
  ]
}
```

Here the top-level 412 and 264 match the attempt that answered, not the sum of both. The 535 input tokens of the declined attempt appear only in `iterations`, so the page reads its per-model counts there.